To see which seat tiers (bundles of model access and spend limits) a Claude for government organization can use, an owner works in the organization admin portal. A tenant administrator starting from the tenant view first selects **Switch to org view**, found in that view's footer. From the portal, **People > Tiers** leads to the **Tiers** page. Tiers where the organization holds no seats can be displayed too, by means of the switch beneath the list.